Priya maintains a Java service at a logistics company that calls Claude through the Anthropic Java SDK, the library kept in the anthropics/anthropic-sdk-java repository. Her team wants to move the service to version 3 of that library. Her plan so far is to raise the version number in the build, see what fails to compile, and patch errors one by one.

A documented route exists for this upgrade. The Anthropic Java SDK has a version 3, and the way to upgrade to it is to follow the migration guide in the Claude API docs. The SDK repository does not list the steps itself; its migration note sends readers to that guide. Priya should therefore open the Claude API docs, find the migration guide for version 3 of the Java SDK, and work through it instead of guessing from compiler errors.